**Plugin shares in the Claude Platform's beta organization API**

The beta organization API on the Claude Platform describes a share as something that the owner of a member-owned Plugin has given. Three kinds of recipient are possible. The owner can give a share to every member of the organization at once, to an RBAC Group, or to one individual member.

Each share is represented by an object named `BetaPluginShare`. One such object stands for exactly one share that the owner has given, so a Plugin shared once with an RBAC Group and once with a single member corresponds to two `BetaPluginShare` objects. The person who gave the share is identified through the Plugin itself: the Plugin's `owner` is the member who gave it.

Two properties set these objects apart in the API. First, shares are read-only there, which means a program can retrieve them through this API but cannot use it to create, change or remove them. Second, a share has no ID of its own. The identifier that a developer works with when asking about shares is therefore the Plugin's, not a share's.

A reader of share data can answer two questions from this model. The question of who gave the share is settled by the Plugin's `owner`, and the question of who could have received it is limited to three cases: the whole organization, an RBAC Group, or one member.